**How many people should pilot Claude at a nonprofit?**

A group of 3–5 team members is the recommended size for gathering pilot feedback on Claude, and these people are called champions. Alongside recruiting them, admins set up shared projects and upload documentation about Claude. The Claude for nonprofits admin guide places these steps in its second phase, Activation, whose aim is getting the first users started and producing early wins.